CA replacement and a certificate option change are separate tasks on a Claude Enterprise MCP tunnel, and they have a required order. Replacing the certificate authority (CA) comes first and must be finished. Only then do you begin the option change, which replaces the running install with a second install that uses the new certificate option. If a replacement is still underway, complete it before adding that second install.